**Following one request through an MCP tunnel**

A scheduled Python job wants `claude-opus-5-6` to call a tool on a private MCP server. The server sits behind an MCP tunnel on Claude Platform, a research-preview feature usable from the Messages API and from Claude Managed Agents.

*Before anything is sent.* The tunnel has to be active: its CA certificate is active and its tunnel stack (cloudflared and Anthropic's proxy, inside the private network) is connected. Because this tunnel was made in the Claude Console, claude.ai cannot use it as a connector.

*The credential.* The job authenticates with a Workload Identity Federation token for the workspace where the tunnel was created. Its scope must be `workspace:inference` or `workspace:developer`. A token limited to `workspace:manage_tunnels` grants no access to the Messages API.

*The call.* With the Python SDK, the job declares the server in `mcp_servers` and refers to it by the same name in `tools`:

```python
import anthropic

client = anthropic.Anthropic()

response = client.beta.messages.create(
    model="claude-opus-5-6",
    max_tokens=1000,
    messages=[{"role": "user", "content": "Greet the night shift with the hello tool."}],
    mcp_servers=[
        {"type": "url", "url": "https://echo.YOUR_TUNNEL_DOMAIN_HERE/mcp", "name": "echo"}
    ],
    tools=[{"type": "mcp_toolset", "mcp_server_name": "echo"}],
    betas=["mcp-client-2025-11-20"],
)
print(response)
```

*In transit.* MCP traffic rides on outbound transport provided by Cloudflare, a subprocessor for the research preview. Cloudflare cannot read the request payload or the response payload. What it receives is metadata: when connections happen and how many bytes they carry, the cloudflared host's egress IP address, a fingerprint of that host, and the tunnel's `*.tunnel.anthropic.com` subdomain. Anthropic's agreement with Cloudflare restricts how that telemetry may be used.